After switching models partway through a Claude API conversation, a developer might want to clean the previous model's reasoning out of `messages`. Leaving it in is the correct course. Anything unreadable to the new model is discarded by the API at no cost, whereas manual removal forfeits a fallback credit as well. The rule for thinking blocks written by another model is therefore to send them.